Ben's company runs its systems on AWS and uses Claude through Amazon Bedrock. His .NET team wants to run agents without switching to another platform, and Ben has been asked which package version lets them start from C#.

The product that fits is Claude Managed Agents on Amazon Bedrock. The Anthropic C# SDK added support for it in version 13.16.0, released on 2026-12-01. Ben's team should therefore upgrade the `Anthropic` package to 13.16.0 or later, since that was the release that brought Managed Agents support for Bedrock.

The only other feature in version 13.16.0 was a new error code, `storage_not_ready`. While the team is updating, they can add `storage_not_ready` to the codes that their error handling recognizes, so that such a failure is logged under its own name.